**Device, file, phone, CRC and multi-camera callbacks in `IZoomVideoSDKDelegate`**

`onMicSpeakerVolumeChanged`, `onAudioDeviceStatusChanged`, `onTestMicStatusChanged`, `onSelectedAudioDeviceChanged` and `onCameraListChanged` are the device callbacks of the Zoom Video SDK's Windows delegate. `onSendFileStatus` and `onReceiveFileStatus` cover file transfer, `onInviteByPhoneStatus` and `onCalloutJoinSuccess` cover phone events, and `onCallCRCDeviceStatusChanged` covers CRC devices. `onMultiCameraStreamStatusChanged` covers multi-camera streams and passes an `IZoomVideoSDKRawDataPipe*`.

```cpp
void onMultiCameraStreamStatusChanged(ZoomVideoSDKMultiCameraStreamStatus status,
                                      IZoomVideoSDKUser* user,
                                      IZoomVideoSDKRawDataPipe* pipe) override {
    // Called when multi-camera stream status changes
}
```